An auto-parts distributor signs its internal HTTPS certificates with its own certificate authority (CA). A developer connecting Claude to the parts-catalog server has the CA file on the host machine and needs the connection to verify against it.

In the Claude Enterprise MCP tunnel stack, `upstream.tls.ca_file` tells `mcp-proxy` the path of a CA bundle for verifying `https://` routes. It has no default. Naming the path is half the job, because the bundle must also be mounted in the proxy's container.

```yaml
upstream:
  tls:
    ca_file: /certs/company-ca.pem   # example path of the mounted bundle
```

On Docker Compose, the mount is a read-only bind mount on the `mcp-proxy` service, and the setting goes in `config/mcp-proxy.yaml`. A Helm install uses `gateway.extraVolumes` and `gateway.extraVolumeMounts` for the mount, with the setting under `gateway.config` in `values.yaml`. The alternative for an `https://` route is `include_system_cas: true`.